Sound from a Zoom session plays back too fast in Kofi's hobby project on Linux, because he guessed at the format instead of reading it. To play or save a chunk of audio correctly, he needs its samples, its size, its rate and its channel count.

The Zoom Video SDK's `AudioRawData` object, which raw audio callbacks receive, reports all four, according to the Zoom plugin's Linux guide in Anthropic's knowledge-work-plugins repository. `GetBuffer()` returns the PCM 16-bit samples. `GetBufferLen()` gives the length in bytes. `GetSampleRate()` gives the rate in Hz. `GetChannelNum()` returns 1 for mono and 2 for stereo. The guide's example reads them and passes them on:

```cpp
char* buffer = data->GetBuffer();           // PCM 16-bit
unsigned int len = data->GetBufferLen();    // Bytes
unsigned int sampleRate = data->GetSampleRate();  // Hz
unsigned int channels = data->GetChannelNum();    // 1=mono, 2=stereo

// Play or save audio
PlayAudio(buffer, len, sampleRate, channels);
```

Kofi replaces his guessed values with these calls.